If a prompt says "leave the venue blank when the announcement gives none," the JSON schema has to accept that answer too, or the reply has nowhere to go. Fewer mismatches occur with Claude API structured outputs when each reply Claude might give has a place in the schema. For missing values, that place is `null`. List it as a second type, or use `anyOf` with `{"type": "null"}` when the field has `enum`, `const` or `allOf`.

```json
"venue": {"type": ["string", "null"]}
```